**Q: My understanding is that self-hosted-llm-batch-inference targets fairly small models, up to about 8B, and jobs that aren't in a hurry. Correct?**

Correct. The self-hosted-llm-batch-inference skill in the AWS Startups Solution Architecture plugin is described in its Claude marketplace listing as being for a self-hosted 1B to 8B generative language model on AWS. The workload is recurring, latency-tolerant offline inference, meaning jobs that run repeatedly and can wait for their results. The listing also names the intended user: a startup without a dedicated ML platform team. Online serving is the subject of a separate skill in the same plugin, self-hosted-llm-serving.